**Q: I administer Claude Code on Windows machines. Which managed settings path did version 2.1.75 drop, and where should the file go?**

Claude Code 2.1.75 removed a deprecated fallback location for Windows managed settings, and its changelog labels the removal a breaking change. The fallback that was removed is:

```
C:\ProgramData\ClaudeCode\managed-settings.json
```

The path to use instead is:

```
C:\Program Files\ClaudeCode\managed-settings.json
```

The folder name `ClaudeCode` and the file name `managed-settings.json` are the same in both paths. Only the parent directory differs: `ProgramData` in the old location and `Program Files` in the supported one. If your managed settings file still sits under `ProgramData`, put it under `Program Files` for Claude Code 2.1.75.